**Listing allowed values and describing fields in a Go tool input**

Declaring that a unit is either celsius or fahrenheit, marking a field mandatory, or explaining what it means is done with struct tags in the Claude Go SDK's beta tool runner, which automates tool execution. Repeating `enum=` lists the allowed values, `required` marks the field, and `description=` adds text, all inside `jsonschema:"..."`. The field's name comes from `json:"..."`. Descriptive text can instead sit in its own tag, `jsonschema_description`.

```go
type ForecastInput struct {
	Location string `json:"location" jsonschema:"required" jsonschema_description:"The city and state, for example, San Francisco, CA"`
	Unit     string `json:"unit,omitempty" jsonschema:"enum=celsius,enum=fahrenheit,description=Temperature unit"`
	Days     int    `json:"days" jsonschema:"required,description=Number of days"`
}
```